**Decision guide: research and reference tools for the design plugin**

This guide covers three connector categories of the design plugin in Anthropic's knowledge-work-plugins GitHub repository: user feedback, knowledge base and product analytics. The plugin connects to tools through MCP servers, and its files name each category with a placeholder that begins with `~~`.

One rule applies to every choice below. According to the plugin's CONNECTORS.md, plugins are tool-agnostic, meaning that their workflows are written around categories and not around particular products. Specific MCP servers are pre-configured in `.mcp.json`, yet any MCP server in the category works.

**Where does user feedback live?**
- In Intercom: this is the included server for `~~user feedback`.
- In Productboard, Canny, UserVoice or Dovetail: these four are listed as other options.

**Where does team documentation live?**
- In Notion: the plugin includes this server for `~~knowledge base`.
- In Confluence, Guru or Coda: each is named as another option for the category.

**Where does product analytics data live?**
- No server is included for `~~product analytics`, which makes it the one category in the design plugin without an included MCP server.
- Amplitude, Mixpanel, Heap and FullStory are the listed options.

**What if the tool is on none of these lists?** An unlisted product can still fill a category if it has an MCP server, because any server in that category works.

**What if nothing is connected?** The plugin's README says that all of its commands work standalone, with the user describing a design or pasting screenshots.